**Running async LlamaIndex code inside a notebook**

Because llama-parse is async-first, its async code needs extra preparation when it runs in a notebook. The Claude Cookbook's Python tutorial on LlamaIndex ReAct agents with Claude, published in March 2024, takes care of this during setup, ahead of building any tools or agents. What it relies on is the `nest_asyncio` module, activated by one call to its `apply()` function:

```python
import nest_asyncio

nest_asyncio.apply()
```